Ines runs a live-trivia host on Claude Haiku 4.5 with a long system prompt. Her deploy script tries to load that prompt into the prompt cache ahead of showtime by copying a normal request and asking for zero output. The script stops on a 400 error.

The technique is cache pre-warming, and it relies on this value:

```json
"max_tokens": 0
```

Her normal requests use extended thinking, the deprecated Claude API setting with thinking type `"enabled"` and a `budget_tokens` budget. Combined with extended thinking, `max_tokens: 0` is rejected with a 400 error, so cache pre-warming isn't possible. Ines should remove that step from the script while the trivia host uses extended thinking. On Claude Haiku 4.5, adaptive thinking isn't available as an alternative.